A rollback plan is due for a firewall log analysis assistant, built at an organization verified for Claude Mythos access. Analysts have chats in progress, and the developer must describe what happens to them on upgrade and on retreat.

```python
model = "claude-mythos-5-1"  # Before
model = "claude-mythos-5-2"  # After
```

The Python change above preserves earlier reasoning. Claude Mythos 5.2 reads the thinking blocks, the stored reasoning sent back each turn, that Claude Mythos 5.1 wrote.

Reversing the change behaves differently. Claude Mythos 5.1 can't read blocks from Claude Mythos 5.2, so the API drops them and the request succeeds. An alert that watches only for errors wouldn't fire, so the plan states plainly that a chat rolled back to `claude-mythos-5-1` continues without the reasoning Claude Mythos 5.2 produced.